**Editing an MCP connector that is already live in the Claude directory**

Submitting a change to a live MCP connector doesn't take its listing down: the existing listing remains in the Claude directory up to the point when the edit gets approval. The developer can tell whether the change is under review from the card on the connector's page in the developer portal. A connector in this position, live with or without a pending edit, has the status **Published**.